**Briefing: webinar tokens, streaming and access links in the Zoom Meetings API**

Of the 19 tags in the Zoom Meetings API reference `skills/rest-api/references/meetings.md`, Webinars has the most operations, at 53. The file belongs to the partner-built Zoom plugin for Claude in Anthropic's knowledge-work-plugins GitHub repository. Its paths extend the base URL `https://api.zoom.us/v2`, and it advises checking the Zoom API Hub operation page for the exact scopes before implementing an operation.

Four GET calls return webinar tokens:

```
GET /webinars/{webinarId}/jointoken/live_streaming
GET /webinars/{webinarId}/jointoken/local_archiving
GET /webinars/{webinarId}/jointoken/local_recording
GET /webinars/{webinarId}/token
```

In order, they return a join token for live streaming, an archive token for local archiving, a join token for local recording, and the webinar's token (`webinarToken`). The last one sits outside the `jointoken` path.

Live streaming has its own resource at `/webinars/{webinarId}/livestream`. GET returns the stream's details (`getWebinarLiveStreamDetails`) and PATCH updates the stream (`webinarLiveStreamUpdate`). To change the live stream status, a client sends PATCH to `/webinars/{webinarId}/livestream/status` (`webinarLiveStreamStatusUpdate`).

Invite links are created with `POST /webinars/{webinarId}/invite_links` (`webinarInviteLinksCreate`). The SIP operation is easy to misread: although `getWebinarSipDialingWithPasscode` starts with "get" and gets a webinar SIP URI with passcode, its method is POST, at `/webinars/{webinarId}/sip_dialing`. Tracking sources, in contrast, are read with GET at `/webinars/{webinarId}/tracking_sources` (`getTrackingSources`).